**`migrate`, `preserved-thinking-migration`, `cost-optimize`: which do I use for invalidated thinking blocks, and must I run the cost one first?**

These Claude API skill subcommands have different roles around preserved thinking, the check that models such as Claude Fable 5.1 and Opus 5.5 apply to replayed `thinking` blocks. `migrate` explains the check and lists the append-only form of each edit. `preserved-thinking-migration` is its executable form, which scans, measures, fixes and re-measures an existing harness. `cost-optimize` is a sibling and not a prerequisite, so you don't need to run it first. If it has already flagged a prefix edit that breaks the prompt cache mid-task, that is the same finding as a preserved-thinking break.